"Opus 5.5 for Work," Anthropic's on-demand webinar, lists among its learning points the improvements of Claude Opus 5.5 over Opus 5.0 and how a person can use Opus 5.5 as a "daily driver." A second point is how to set ambitious goals with Claude. The webinar features three Anthropic speakers: Amelia Pedone from Customer Success, Nathan Wu from Applied AI, and Nicholas Lin, Head of Product for Financial Services.